A white-label chat widget for gyms is deployed on different Claude models and platforms for different customers. To announce schedule changes mid-chat, its developer plans to try the newer message format, wait for a failure, and retry another way.

The format in question is the Claude API's mid-conversation system message, a `role: "system"` entry appended to `messages[]`. Whether to send one should be decided up front from the model ID and the platform, not by catching an error. Claude Opus 5.6 supports it, for example, while Claude Sonnet 5 does not.

Where it is supported, the widget appends this after the member's message:

```json
{"role": "system", "content": "Tonight's spin class is cancelled."}
```

Where it is not, the operator instruction goes in a `<system-reminder>` block, which is tagged text within a user turn:

```json
{"role": "user", "content": "<system-reminder>Tonight's spin class is cancelled.</system-reminder> What's on tonight?"}
```